**Briefing: Anthropic's Healthcare Administration Contact Page**

Anthropic keeps a contact-sales page for healthcare administration at https://claude.com/contact-sales/healthcare-administration. It opens with an invitation, "Tell us about your use case," and describes what Claude does for payers. In healthcare, a payer is an organization that pays for care, such as a health insurer or health plan.

Anthropic's central statement on the page reads: "Claude helps payers modernize legacy systems, build agents for complex workflows, and reduce cost on G&A tasks—powered by AI aligned with your organization's values and compliance requirements."

That sentence names three areas of work:

1. **Legacy modernization.** Legacy systems are the older software an organization still depends on. Anthropic says Claude helps payers modernize them.
2. **Agents for complex workflows.** An agent is an AI system that carries out multi-step work. According to the page, Claude helps payers build agents for workflows that are complex.
3. **Lower G&A cost.** G&A stands for general and administrative. Anthropic's claim is that Claude helps payers reduce what these tasks cost.

One description applies to all three areas. Anthropic presents the work as powered by AI that is aligned with the customer organization's own values and with its compliance requirements. These are Anthropic's claims about its product, made on a sales page, and they refer to Claude by name without tying them to a model version. The page ends with the line "Transform how your organization operates with Claude."